**Should I pad my images to a multiple of 28 before sending them to the Claude API?**

*A colleague said Claude works on 28-pixel multiples, so I was about to add blank borders after resizing. I figured that otherwise my coordinates would shift.*

Skip that step. Resize to the target dimensions and send the result as it is, because Claude adds the padding itself. It extends the bottom and right edges to the next multiple of 28 pixels, so a 924×1307 image becomes 924×1316. The origin `(0, 0)` sits at the top-left corner, and padding leaves it where it was. Coordinates that Claude returns therefore still point to the same pixels in the pre-resized image you uploaded.